**I assumed Claude could only answer in chat text. I want a record of its statistical checks that I can go through line by line. Possible?**

Claude in Claude.ai can build an Excel audit workbook that documents the verification of a paper against its raw data. Ask for a separate sheet for each analysis showing the calculations step by step, plus a summary sheet highlighting the issues you should understand before relying on the work. You can also specify the design: professional formatting, frozen headers, filtered columns, and clear notes explaining what was found. Include this in the same prompt where you ask Claude to extract the paper's statistical claims and rerun them on the data files you uploaded.